**Questions for enterprise leaders planning Claude deployments, drawn from Quantium's experience**

The following guide is built on remarks by Justin Spratt of Quantium, an AI and data analytics company based in Australia, in a Claude Enterprise customer Q&A with Anthropic. The judgments are Spratt's.

**Is the choice of agent platform being made together with the choice of cloud?** Spratt said most enterprises fold these into one decision without realizing it need not be one. The agent layer, where AI agents are built and deployed, does not technically have to be tethered to the infrastructure layer underneath it. An organization that assumes otherwise is, in his view, making a mistake.

**Are technology and security leaders asking about Claude Cowork?** Cowork is Anthropic's product that gives Claude access to local files so it can complete tasks autonomously for non-technical knowledge work. Spratt reported that interest in it is widespread among Quantium's contacts: "The demand for Cowork is enormous. Every CIO and CISO we talk to is asking about it." A CIO is a chief information officer and a CISO a chief information security officer.

**Have administrators defined roles for knowledge workers?** According to Spratt, this is what rolling out Cowork well requires. Agents can act autonomously only after admins have set up those roles.

**What about security controls?** Spratt described them as following from the role work. After the mapping of roles is in place, he said, the information security guardrails fall into place.